**Q: Before Claude writes a query against our CorralData setup, it surely needs to know what tables and columns exist. Does the connector give it any way to look around, or do I have to paste in our schema?**

The CorralData connector for Claude includes its own tools for exploring schemas and tables. There are seven of them:

```
search_tables
list_tables
list_schemas
describe_table
describe_tables
get_relationships
get_column_values
```

Note that `describe_table` and `describe_tables` are two distinct tools, one singular and one plural. The set goes beyond finding and listing tables: it also has `get_relationships` and `get_column_values`. These tools sit in the same connector as the SQL tools, such as `execute_sql`, which fits the Claude marketplace listing's description of managing schemas and running SQL through natural language via AskCorral.